## Two things a file-moving MCP tool handles itself

A connector tool that transfers a file with Claude shouldn't stop to ask the user a question, and it should check what every call passes to it. In MCP terms, the question would be an input request, and such a tool doesn't return one. The checking is validation, done in the server's own code on each call. Pick a validator that tolerates the schema keyword on file arguments, `x-mcp-file`. File transfers run on `io.modelcontextprotocol/files`, an experimental extension where breaking changes are expected.